**Q: Is there a built-in `approve` method in the Ruby SDK for Claude Managed Agents tool calls that are waiting on permission?**

A: The approval logic is yours to write: ask a person or apply your own rule. You deliver the decision as a `user.tool_confirmation` event through the beta `send_` method. Set `tool_use_id` to the `id` of the paused tool-use event (the one with `evaluated_permission == :ask`) and `result` to `"allow"` or `"deny"`.

```ruby
client.beta.sessions.events.send_(
  session.id,
  events: [{
    type: "user.tool_confirmation",
    tool_use_id: event.id,
    result: approve(event) ? "allow" : "deny" # approve is your own method
  }]
)
```

Here `event` is an `:"agent.tool_use"` or `:"agent.mcp_tool_use"` event from the session stream. Make `approve` deny when nobody is watching the run, and never let it allow every paused call.